When a proposed practice and the privacy policy point in different directions, one of them has to give. The usual outcomes are that the practice is adjusted to fit the policy or that the policy is moved to a defensible new position. Saying which should change, and why, is the job of the Resolution line for each conflict in the direct query output of the policy-monitor skill, in the privacy-legal plugin of the GitHub repository anthropics/claude-for-legal.